A developer who wants a branch name for the story at hand can get the suggested one from within Claude Code. The same developer can open that story there and, once the work has shipped, set it to Done. The Claude marketplace listing for the Shortcut plugin describes this sequence as the way to use Shortcut stories in Claude Code.